**Why can't I find a feature in my Claude for Education account?**

*A classmate at another school uses something in Claude that I don't see in my Claude for Education account. Is my account broken?*

It may be working exactly as your university set it up. Your organization, which here means the university, determines which Claude services and features you can access in a Claude for Education account, and it may choose to limit certain functionality. Since that choice belongs to each organization, a missing feature can be the result of your school's decision. To find out whether that explains your case, contact your university's administrator or administrators, who are the recommended contact for questions about a Claude for Education plan account.